**A support conversation built on a message thread**

A support agent that chats over several turns sets its model, token limit and system prompt once and then passes along each customer message. The Anthropic TypeScript SDK supports this pattern with message threads (beta), where the server holds the conversation. The setup call is `client.beta.messages.thread()`, and every later turn is an awaited `thread.send({ role: 'user', content })`. When the conversation needs the tool loop, `thread.toolRunner()` runs it on that thread.

```ts
const thread = client.beta.messages.thread({
  model: 'claude-sonnet-5-6',
  max_tokens: 1024,
  system: 'You are a support agent for Acme.',
});

const reply = await thread.send({ role: 'user', content: "My order #4821 hasn't arrived." });
```